Whenever a comic-script assistant on Claude Fable 5.1 sees a warning about earlier reasoning, it shows writers "Claude forgot part of your plot." The warnings all have the type `thinking_mismatch_allowed`, so the banner is wrong.

That type appears in the response's `input_transformations` array, which the beta header `thinking-binding-controls-2026-08-01` enables. It says that a replayed `thinking` block failed the preserved-thinking prefix check, which compares the system prompt, tools and earlier messages with what the block's `signature` recorded, but that the request got no error. The model received the block unchanged, and the block was billed. Claude Fable 5.1 is one example of where this can happen, when `thinking.block_binding.prefix_mismatch_behavior` is left unset.

Remove the banner and log the entry as a sign that the app edits sent history. Only `thinking_dropped` means a block was removed.